**How to add machine identity to Claude Code telemetry across a team**

Claude Code exports metrics and events through OpenTelemetry (OTel), and it attaches resource attributes such as `os.type` and `host.arch` that describe the environment. The machine's name and ID aren't among them unless you ask for them. These steps turn them on for a group of developers.

1. **Try it on one machine.** Enable telemetry and set the host variable, then start a session:

   ```bash
   export CLAUDE_CODE_ENABLE_TELEMETRY=1
   export OTEL_METRICS_EXPORTER=console
   export OTEL_RESOURCE_INCLUDE_HOST=1
   claude
   ```

   With `OTEL_RESOURCE_INCLUDE_HOST=1`, the exported data gains two resource attributes, `host.name` and `host.id`.

2. **Consider what the values reveal.** Host names frequently include a person's name, and `host.id` identifies the machine in a lasting way. Both bear on the privacy of the people using those computers.

3. **Tell the users if you deploy it through managed settings.** When an administrator sets `OTEL_RESOURCE_INCLUDE_HOST=1` in managed settings, Claude Code displays no notice to the people on those machines. Let them know yourself that `host.name` and `host.id` are now part of the export.

4. **Consult the Bedrock guide if your team uses Amazon Bedrock.** Detailed usage monitoring guidance for that platform is in "Claude Code Monitoring Implementation (Amazon Bedrock)". It lives in the GitHub repository `aws-solutions-library-samples/guidance-for-claude-code-with-amazon-bedrock`, at the path `assets/docs/MONITORING.md`.

To confirm that a metrics setup is exporting at all, look for `claude_code.session.count`, which Claude Code emits when a session starts.